**Q: I don't have our JWT issuer details ready yet. Does that block me from creating the confidential OAuth app for Claude sign-in?**

It doesn't, because client authentication comes after the app exists. When you create a confidential client (an app whose back end authenticates it) for signing in with Claude, which is in beta, finish the Claude Console form by clicking **Continue** and then **Skip for now**. Later, open the app's **Client authentication** tab and set up either a client secret or a signed JWT from your identity provider. A confidential client needs that in place before you publish.

The ending differs for a public client, such as a CLI tool with no back end: it clicks **Create** and has no client authentication to set up.